An aquarium-supply wholesaler's engineer asks what evidence about past access records would not depend on whatever the server says later. The answer is a record the company made itself. The Access Transparency transparency log (beta) publishes checkpoints, signed statements that commit to every entry so far through a Merkle tree hash, and your own copy of what the log said on a particular day is the strongest evidence available to you. Write each verified checkpoint with `axt-verify --save FILE` and archive it, daily for example, in storage the company controls. Months afterwards, pass it back with `--from FILE`, or `--from-trusted` if its signing key has rotated out. A consistency proof must then lead from the archived checkpoint's tree size to the checkpoint being served at that time, and verification fails if it does not.